`IT.md` covers computer support and `it.md` covers Italian-speaking guests. Both are notes kept by a hostel's front-desk agent, and the owner plans to run that agent on the iMac behind reception.

Those two names are a problem on that machine. The agent uses a memory store in Claude Managed Agents (beta), and in a self-hosted sandbox the worker process downloads the store's memories to the host's disk, under `/mnt/memory`. macOS volumes are case-insensitive by default, which means two memory paths that differ only in capitalization collide there.

Anthropic recommends running the worker on a case-sensitive filesystem, where `IT.md` and `it.md` stay distinct. If the hostel keeps the iMac's default volume, the paths need to differ by more than letter case, for example `tech-support.md` and `italian-guests.md`.